`/plugin` is a Claude Code command that you type at the prompt of a running Claude Code session. Entering it there opens an interactive panel. It is not a standalone program, so a shell such as Bash, Zsh or PowerShell has nothing to run when you type `/plugin` at its prompt. Start a session first:

```shell
claude
```

Then, at the Claude Code prompt:

```text
/plugin
```